Claude Mythos 5.2 (`claude-mythos-5-2`) matches Claude Fable 5.2 in capabilities, but its availability is restricted. Only organizations verified through one of Anthropic's verification programs, such as the Cyber Verification Program, can use it. An organization has two ways to request access to Claude Mythos 5.2: apply to the verification program that covers its use case, or get in touch with its Anthropic account team.